The Connector Requests API is a beta part of the Claude platform's organization API. It handles the requests that an organization's members make for directory connectors, and it lets the organization list, retrieve, approve and deny them. Every endpoint lives under one base path, and an individual Connector Request is identified by the `directory_connector_id` of the connector that members asked for.

```
/v1/organizations/connector_requests
/v1/organizations/connector_requests/{directory_connector_id}
```